**Seeing the connector icon instead of your MCP App's own icon**

If Claude displays the connector's icon or the listing's logo where a custom image was expected, no error message will explain why. One cause is that no entry in the `icons` list satisfies the rules on source, format, size, connector and names. Should the entry pass all of those, two other explanations remain: the conversation may not offer the feature, or the organization may lack access. The feature in question is the declared icon for MCP Apps.